**If I turn on automatic caching in the Messages API, must I remove the `cache_control` markers already on my content blocks?**

No. When automatic caching launched on February 19, 2026, it worked alongside existing block-level cache control, which remained useful for fine-grained optimization. The difference lay in placement. For automatic caching, you added a single `cache_control` field to the request body. The system then cached the last cacheable block and moved the cache point forward as the conversation grew, so you no longer had to manage breakpoints manually. At launch the feature was available on the Claude API and Microsoft Foundry, so keep that platform list in mind if you also send traffic elsewhere.